A property-management company runs an agent that triages tenant maintenance requests, and its checklist for tidying credentials has one line: "remove outside keys." The team wants to know what comes after that line is ticked.

The agent runs on Claude Managed Agents (beta) in a `limited` cloud sandbox. The migration that moves Claude API calls out of such sandboxes removes keys owned by other organizations and leaves two groups behind. One group belongs to the session's organization, meaning the organization that runs the session. The other belongs to trusted organizations, the ones listed under **Trusted organizations for sandboxes** in the Claude Console.

A separate cleanup job covers both groups, and each gets the same two actions. The team moves the remaining calls out of the sandbox, for example to its own machine, CI or servers, and then removes the keys, including any held in a vault.